# Reference card: Sealed Safety Data lifetimes by platform

Enterprise Frontier Safeguards (EFS) is a beta offering that requires a bucket in the customer's own cloud account for Sealed Safety Data, the category that holds prompts, responses, and model reasoning encrypted in Anthropic's format. That data doesn't accumulate without limit. The *retention period* is the limited number of days for which it remains in the bucket after the request is sent, and its upper bound is 28 days.

| Platform | Retention period for Sealed Safety Data |
| --- | --- |
| Claude Platform | Up to 28 days after you send the request |
| Claude Platform on AWS | Up to 28 days after you send the request |
| Claude Models on Google Cloud (Anthropic managed) | Up to 28 days after you send the request |

All three rows carry the same figure, so an organization that runs EFS on Claude Platform on AWS and on Claude Models on Google Cloud (Anthropic managed) works with one number for both. The words "up to" belong to the figure and should stay attached whenever it's quoted.

**Note for Google Cloud Storage buckets.** When the customer-owned bucket is in Google Cloud Storage, expiry is carried out by lifecycle rules on the bucket itself. Each Sealed Safety Data object is deleted after it's 28 days old. Permanent removal is a separate, later step that comes at least a day afterward.

The card describes Sealed Safety Data only. Transcripts and Safety Correspondence are separate data categories in EFS.